To cut down on false or context-contradicting statements from Claude, a developer can start with three prompting moves: explicitly permit Claude to admit uncertainty, have it pull word-for-word quotes so that its answer rests on the actual text, and have it cite quotes and sources for each claim. Together these make up the basic strategies for minimizing Claude's hallucinations.